**Seeing which MCP resources are available to an agent (TypeScript Agent SDK)**

An application built on the Claude TypeScript Agent SDK may want to show the available MCP (Model Context Protocol) resources, each labeled with its server. That listing arrives as an array in which `uri`, `name` and `server` are always present, while `mimeType` and `description` may be absent. The array's type is `ListMcpResourcesOutput`, and the tool that produces it is named `ListMcpResourcesTool`, with the `Tool` suffix.

```typescript
function label(resource: { uri: string; name: string; server: string; description?: string }) {
  return `${resource.server}: ${resource.name} (${resource.description ?? resource.uri})`;
}
```